The Monte Carlo MCP (Model Context Protocol) server, according to its Claude marketplace listing, gives Claude direct access to the user's data & AI observability platform. The listing names four kinds of work that this access supports: querying alerts, exploring lineage, creating monitors, and evaluating AI agent performance. It says these apply across the user's entire data stack.